**Finding out who changed an agent's memory**

Tracing who altered a memory, and when, is possible because Claude Managed Agents memory stores (beta, persistent between sessions) record each mutation as an immutable snapshot. The same history lets you view an earlier state, bring it back, or use redact to strip sensitive content from it. These snapshots are memory versions, identified by `memver_...` IDs. This Python code lists them for the memory `mem` in `store`:

```python
versions = client.beta.memory_stores.memory_versions.list(
    store.id,
    memory_id=mem.id,
)
for version in versions:
    print(f"{version.id}: {version.operation}")
```